During code review of a plant-care reminder app, a teammate asks where the Claude API version gets specified. Nothing in the repository mentions one, and she offers to add it by hand.

The Anthropic Python SDK already sends the `anthropic-version` header automatically, set to the API version for the SDK's major version. If an override is truly needed, `default_headers` on the client applies it to all requests and `extra_headers` applies it to one. `My-Custom-Value` below is a placeholder.

```python
from anthropic import Anthropic

client = Anthropic(
    default_headers={"anthropic-version": "My-Custom-Value"},
)

client.messages.with_raw_response.create(
    max_tokens=1024,
    messages=[{"role": "user", "content": "When should I repot a fern?"}],
    model="claude-opus-5-6",
    extra_headers={"anthropic-version": "My-Custom-Value"},
)
```

Overriding default headers carries a risk: it might result in incorrect types and other unexpected or undefined behavior in the SDK. The app has no such need, so the header can stay untouched.